**Q: New to this. I want Claude Code to check on something at regular intervals. Should I set up a channel?**

For timed checks, use session-scoped scheduled tasks. They poll on a timer, which matches what you describe.

Channels work the other way around. A Claude Code channel is an MCP server that pushes events, such as CI results, chat messages, or monitoring alerts, into your running local session, and Claude reacts when they arrive. Channels are a research preview feature, and their events only arrive while the session is open.

Choose scheduled tasks when you want Claude to poll on a timer, and choose a channel when you want it to respond to events pushed into the session.